Synthesis is the fifth and last step in the strategy of the `/research` slash command in the research-agent demo of Anthropic's claude-agent-sdk-demos repository. It tells Claude that, after all research is complete, it should automatically spawn report-writer, the demo's subagent for producing reports. The result is to be a comprehensive synthesis created in `files/reports/`.